The `/usage` dialog in the Claude Code VS Code extension shows two things when you're signed in with a claude.ai subscription: bars for your plan limits, and a breakdown of what counts against those limits. A claude.ai subscription here means a Pro, Max, Ultra, Team, or Enterprise plan. Open the dialog by typing `/usage` in the chat panel's prompt box. On a third-party provider such as Amazon Bedrock, the plan usage bars aren't available.